After a weekend trial of an automated error report, Leila, a freelance web developer, wants to remove everything she created. She also wants to know where the troubleshooting notes are in case a client asks for the same setup later. She was using the Sentry triage quickstart for Claude Managed Agents, in `managed-agents/sentry` of anthropics/claude-quickstarts.

Cleanup is the job of `teardown.py`. It archives everything, clears the deployment ID from `.env` and removes `claude-lock.json`, the file in which `ant apply` recorded the IDs of her agent, environment and vault.

The notes are in `skill.md`, which holds the mental model, gotchas, setup checklist and debugging guidance. Before Leila sets the project up on another machine, she should check one version: the quickstart requires the `anthropic` package at 2.0.0 or later.